Sixty messages back from a request that allowed 100 might be the whole transcript, or the response might have reached its size limit and cut the page short. On the Claude Compliance API messages endpoint for local sessions (Claude Enterprise sessions that ran on users' machines), any page can fall below `limit`, from the default of 100 up to the maximum of 1,000. The reliable test is `next_page`: while it holds a value, pass that value as `page` and request again, until it comes back `null`.